Can code running in Anthropic's code execution container use a tool that the developer's own harness executes? On the Claude API it can, and server-side tools work too. Claude writes a script that treats tools as functions, and the container halts at every such call until the call has been executed on whichever side it belongs. The name for this mechanism is programmatic tool calling (PTC).